**Proving that users can't add MCP servers**

An administrator who has deployed `managed-mcp.json` wants evidence that Claude Code now blocks user-added servers. The expected evidence is this error:

```
Cannot add MCP server: enterprise MCP configuration is active and has exclusive control over MCP servers
```

A placeholder address works for triggering it, since Claude Code applies the policy before making any connection. On a managed machine, the command to try is `claude mcp add --transport http test https://example.com/mcp`.